**Answers from the company's own records**

A maintenance planner keeps asking the same kind of question: what has gone wrong with a given machine before, and what does the company's procedure say to do about it? General advice does not help him, because the answer depends on his company's equipment and history.

The Motherboard connector for Claude addresses this. Motherboard is a service knowledge platform for field service teams, and the connector gives Claude read-only access to the company's Motherboard workspace. The planner can then ask Claude questions about his own operation, and the answers are grounded in the company's records: service tickets, equipment records, SOPs (standard operating procedures) and service manuals. Read-only means Claude can consult those records to answer him but cannot alter them.